`-listen` sets the HTTPS listen address of `cma-dispatcher`, the Kubernetes dispatcher for Claude Managed Agents sandboxes, and defaults to `:8443`. The serving certificate comes from `-tls-cert-file` and `-tls-key-file`, whose defaults are `/etc/cma-dispatcher/tls/tls.crt` and `/etc/cma-dispatcher/tls/tls.key`. Log output is controlled by `-log-format`, which accepts `text` or `json` and uses `text` when nothing is set.